Suppose a Claude API request declares the browser use toolset, switches on its `javascript_exec` member, and needs a prompt-cache breakpoint there. The breakpoint goes beside `type`, outside the per-member `configs` object:

```json
{
  "type": "browser_toolset_20260801",
  "configs": {
    "javascript_exec": { "enabled": true }
  },
  "cache_control": { "type": "ephemeral" }
}
```

The same entry-level placement applies to `computer_toolset_20260801`. The property that sets the breakpoint is `cache_control`, and every tool type accepts it. A deferred tool can't carry it, and a toolset entry whose members defer shouldn't have it either.